The Files API can store the rubric, a markdown document of scoring criteria, for an outcome in Claude Managed Agents (beta). With the Python SDK, the markdown is first written to a file and then passed to `client.files.upload`. The `id` on the returned object becomes the `file_id` in the `user.define_outcome` event.

```python
from pathlib import Path

from anthropic import Anthropic

client = Anthropic()

RUBRIC = """# DCF Model Rubric

## Output Quality
- All figures are in a single .xlsx file with clearly labeled sheets
"""
Path("/tmp/rubric.md").write_text(RUBRIC)

rubric = client.files.upload(file=Path("/tmp/rubric.md"))
print(f"Uploaded rubric: {rubric.id}")
```